**Q: If one of the workers returns nothing, does a blank just end up in my results?**

Not in the Claude Cookbook orchestrator-workers recipe (December 19, 2024). Its Python implementation validates every response from the worker LLMs, the calls that carry out the subtasks planned by the orchestrator, so empty outputs are caught and handled. After extracting the content of a worker's `response` XML tag into `worker_content`, the `process()` method runs this check, where `task_info` is the subtask:

```python
if not worker_content or not worker_content.strip():
    print(f"⚠️ Warning: Worker '{task_info['type']}' returned no content")
    worker_content = f"[Error: Worker '{task_info['type']}' failed to generate content]"
```

Empty or whitespace-only output prints a warning, and an error string naming the subtask type takes its place in the results.